A Python chat loop on the Claude Messages API should store the assistant's reply only when the stream was not stopped by a safety classifier. The code below saves `response.content` for other endings, while a refused ending drops the last turn with `messages.pop()` and tells the user. The branch depends on comparing `response.stop_reason` with `"refusal"`.

```python
client = anthropic.Anthropic()
messages = [{"role": "user", "content": "How do I prevent buffer overflows in C?"}]

with client.messages.stream(
    model="claude-opus-5-6", max_tokens=1024, messages=messages
) as stream:
    for text in stream.text_stream:
        print(text, end="", flush=True)
    response = stream.get_final_message()

if response.stop_reason != "refusal":
    messages.append({"role": "assistant", "content": response.content})
else:
    messages.pop()
    print("\n[This response was stopped. Try rephrasing your message.]")
```